Within the `anthropic_beta_agent` resource of the Anthropic Terraform provider (public beta), `multiagent.multiagent_20261001.workflows.enabled.inline_agents` controls whether a workflow run's plan can define inline agents. The resource stands for a Claude Managed Agents agent, and workflow runs are runs that this agent starts. The attribute defaults to enabled. If it is removed from the configuration, the current value is kept.

```terraform
multiagent = {
  multiagent_20261001 = {
    workflows = {
      enabled = {
        inline_agents = { disabled = {} }
      }
    }
  }
}
```